Counting the tunnel clients of a Claude Enterprise MCP tunnel on Kubernetes starts with the pods, since a tunnel client and the proxy run in each one. The total across all installs of the tunnel has to stay at three or fewer. If a first install runs the default of two, a further install has room for one. The Helm chart calls the pods and the proxy alike `gateway`, and the setting is `gateway.replicaCount` in `values.yaml`:

```yaml
gateway:
  replicaCount: 1
```